# Incident review: a Claude agent read a file before writing it

**What happened.** A Python agent built on the Claude API gave `claude-opus-5-6` two custom tools, `write_file` and `read_file`. One response contained a `tool_use` block (a tool call) for each, aimed at the same path. The agent passed both to `asyncio.gather`, and the read finished first and returned old contents.

**Cause.** The Claude API prescribes no execution order for multiple calls. Concurrent, sequential and mixed execution are all permitted, so the choice belonged to our code. The exceptions are the computer use and browser use tools, whose batched calls must run sequentially. Tools with side effects, shared state or ordering requirements might be better run one at a time, and these two tools shared a file.

**Fix.** File tools now run in order of appearance. When a write fails, the remaining calls are skipped, but each still receives a result with a short explanation:

```json
{
  "type": "tool_result",
  "tool_use_id": "toolu_02",
  "is_error": true,
  "content": "Not executed: the preceding write_file call failed."
}
```

Sequential execution does not change the reply format. The next user message holds one `tool_result` for every `tool_use` block, and any text comes after all of them. Those two rules keep parallel tool use working. With every result collected in `tool_results`, the loop continues:

```python
messages.extend(
    [
        {"role": "assistant", "content": response.content},
        {"role": "user", "content": tool_results},
    ]
)
final_response = client.messages.create(
    model="claude-opus-5-6", max_tokens=1024, messages=messages, tools=tools
)
final_text = next(
    block.text for block in final_response.content if block.type == "text"
)
```

The second request reuses the same `tools`.